**Q: I thought only my system prompt and messages could instruct a Claude Managed Agents agent. Files are just data, aren't they?**

Some files become instructions through the `read` tool. In Claude Managed Agents (beta), this happens in two ways:

- An agent with `read` loads skills from the `.claude/skills` directory of a mounted GitHub repository as agent instructions, and no review step takes place.
- In a cloud environment, reading a file with `read` can also load `CLAUDE.md` and `AGENTS.md` files as instructions.

Mount only repositories you trust, whatever other tools the agent holds. If someone outside your team can write to a repository, package or archive, handle it as untrusted input, meaning text that can direct the agent to use its powerful tools.